**I always assumed Claude's reasoning gets thrown away once it calls a tool, so each turn starts cold. Is that right?**

No, that assumption is mistaken. An agent built on Claude Platform with thinking, which is Claude's reasoning before it responds, can reason in the gaps between its tool calls. It can also keep that reasoning from one turn of the conversation to the next. Anthropic demonstrates both abilities in a thinking example titled "Build an agent that thinks across tool calls." There you build a small inventory agent that reasons between tool calls and carries its reasoning forward across turns.